`agent.tools` and `agent.mcp_servers` can be replaced on an existing Claude Managed Agents session by calling `sessions.update()`, provided that the session is `idle`. The change is a session-local override: it applies to that session and leaves the agent object as it was. Vaults are different. `vault_ids`, which attaches credentials for MCP (Model Context Protocol) servers, is create-only, so the update can't alter it.